**Postmortem (illustrative): a few long conversations dominated the Claude bill**

**Summary.** A research agent on Claude Haiku 5.5, calling the Messages API, ran cheaply on most tasks. A handful of long conversations accounted for most of the month's spend.

**Finding 1: prompts crossed 100,000 tokens.** Beyond that size, Claude Haiku 5.5 bills every token of the request, output included, at 5 times the price. The team had assumed cached tokens were exempt, but cache reads and writes count toward the 100,000.

**Finding 2: compaction fired too late.** Compaction at a token threshold was on with `trigger` at its default of 150,000. The value should sit a little below 100,000 minus the prompt's largest growth between requests. In Anthropic's test with 10,000-token turns, 90,000 cost 70% less per request than the default. Compacting between tasks, before the prompt passes 100,000, is the other route.

**Finding 3: the cache read share was 71%.** A share below about 80% is the signal to hunt for something breaking the prompt cache. In a full day of real traffic, the median agent loop read 84%, and the top 10% read 94% or more.

**Not adopted without a test: context editing.** This token-hygiene lever cost more than it saved on a short run that Anthropic measured, and it changed nothing on a long one.

**Guardrails.** For agent loops with a few very costly runs, the guidance is a Claude Managed Agents session budget plus a workspace spend limit. The team set the workspace limit, and added session budgets to its agents on Managed Agents, with amounts in cents ("500" is $5).